**Nobody on my team started anything, yet our migrated Claude Security project is scanning and being charged. Why, and how do we stop it?**

Your project probably had a scan schedule turned on in the earlier version of Claude Security. Such projects normally started continuous monitoring, meaning ongoing review of all the project's code, by themselves within a day or two after the move, charged at token cost. To stop it, the owner or anyone with the Full role clicks "Pause scans" in the project's menu. Not every scheduled project started, though: some arrived paused, for example when another project already covers the same code, so check each one. Claude Security is an Enterprise beta.